Choosing "your own server certificate" for an MCP tunnel in Claude Enterprise means that the tunnel stack's setup component neither creates the certificate authority (CA) nor issues the server certificate. You create the CA, an Owner or Primary Owner adds it in claude.ai, and the CA key remains in your own certificate system. Since the server certificate is issued by you, checking it and renewing it fall to you as well.